**Q: I already opted in to voice data sharing in the Claude Android app, so why does it still ask me about individual conversations? I thought opting in sent everything automatically.**

Opting in doesn't share every conversation by itself. Afterward, Claude for iOS and Android sometimes shows a card at the end of a conversation, asking whether to share its audio recording and voice chat data with Anthropic. "Allow" shares that one, while "No thanks" deletes it.

The first time you tap "Allow" on such a card, you pick a mode. "Always allow" shares eligible conversations automatically, and "Ask each time" lets you go on deciding one conversation at a time. Sharing is available on Free, Pro, Max, and Ultra plans.